**Interactive sign-in: connection fields for the Vertex AI provider**

**Interactive sign-in** is the **Credential kind** for in-app Google sign-in when Claude Desktop on 3P uses the Vertex AI provider (Google Cloud's Agent Platform). The administrator enters:

* **GCP project ID** and **GCP region** (for example `us-east5`)
* **Google OAuth client ID**, such as `1234567890-abc123.apps.googleusercontent.com`
* **Google OAuth client secret**, such as `GOCSPX-xxxxxxxxxxxxxxxxxxxx`

Leave **Google OAuth scopes** empty to get the default. **Vertex AI base URL** is optional, and the **GCP credentials file path** field is hidden.